**Two `ant` options with "raw" in the name**

`--format raw` makes the `ant` CLI for the Claude API print the response body's raw JSON bytes, and it does not auto-paginate. On a list endpoint, it also changes the target of `--transform` (the GJSON filter flag): the expression runs against the pagination envelope instead of each item. `--raw-output` does something unrelated despite the similar name. It removes the JSON quotes from string results, the way `jq -r` does.